**The allow decision for a custom tool call**

Allow is one of the permission decisions that the server can give for a call to a Managed Agents custom tool, configured under `tools.custom` in the `anthropic_beta_agent` resource of the Anthropic Terraform provider. On allow, the client runs the tool and sends `user.custom_tool_result`. The decision itself is reported in `evaluated_permission` on the call's `agent.custom_tool_use` event.